**When processed content steers an agent**

A file, a webpage, or a piece of user input can change what an AI agent does next if the agent decides its steps from context and goals instead of a fixed code path. The term sometimes used for this effect is prompt injection. It applies to Claude Code and to the Agent SDK, because both work out their actions dynamically while running code, accessing files, and interacting with external services for the person they act for.